# Troubleshooting: Claude Code doesn't trust your custom CA

**Symptom:** you set `NODE_EXTRA_CA_CERTS`, the variable that makes Claude Code trust a custom certificate authority (CA) directly, yet connections fail.

```bash
export NODE_EXTRA_CA_CERTS=/path/to/ca-cert.pem
```

**Cause 1: the file didn't load as a whole.** Look for either warning:

* `Claude Code used only the certificates that it could read in full from the NODE_EXTRA_CA_CERTS file`
* `Claude Code ignored all of the NODE_EXTRA_CA_CERTS file: it holds no certificate that Claude Code can read`

A connection that depends on a skipped certificate can fail. Read the warning to the end, since its full text explains the repair. Skipped certificates keep working if they are also in the CA certificate store, which by default covers the Mozilla certificates bundled with Claude Code and the operating system's store. If the CA belongs to a TLS-inspection proxy, install its root certificate in the OS trust store.

**Cause 2: the session is an Anthropic-hosted cloud session.** No matter where you start one, Claude Code ignores `NODE_EXTRA_CA_CERTS` when it comes from a settings file `env` block. The same goes for the proxy variables, `NODE_TLS_REJECT_UNAUTHORIZED`, `CLAUDE_CODE_OAUTH_SCOPES`, `CLAUDE_CODE_CLIENT_CERT`, `CLAUDE_CODE_CLIENT_KEY` and `CLAUDE_CODE_CLIENT_KEY_PASSPHRASE`.

**Cause 3: Claude Desktop's environment already has a value.** If Desktop starts the session with a proxy or TLS variable already set, Claude Code can ignore what any settings file says for that variable. For a local session, add your certificate or proxy value to a saved local environment. A proxy variable that your organization deploys still wins over the same variable saved there.